One PHP class in a garden-center web shop has grown to do everything Claude-related. It defines the plant-advice assistant, edits that definition when the wording changes, and launches a conversation for each shopper. The maintainer wants to know where to cut it apart.

Claude Managed Agents has a recommended dividing line with two sides. The control plane covers creating and updating agents and environments, and it belongs to the Anthropic CLI, `ant`, which syncs version-controlled definition files through `ant apply`. The data plane covers running sessions with the stored agent ID, and it belongs to application code.

For the shop, the defining and editing methods become files synced by the CLI, and the class keeps only this job:

```php
$session = $client->beta->sessions->create(
    agent: $storedAgentId,
    environmentID: $storedEnvironmentId,
    title: 'Shade plants question',
);
```